# Why an in-house plugin's name is missing from Claude Code telemetry

An administrator may find that a plugin from the company's own marketplace shows up in the OpenTelemetry backend with no real name. That is Claude Code's default: on plugin and skill events, `plugin.name` and `marketplace.name` are redacted or dropped for plugins that aren't built in, unless they come from a marketplace whose names pass through unchanged. The marketplaces that get this verbatim treatment are the official-tier marketplaces.